**My unit test expects the reply to start with `The answer is (`, because that's what I put in the final `assistant` message. Should the assertion pass?**

No. That final `assistant` message is a prefill, and the Claude Messages API returns only the continuation that Claude writes after it. With Claude Opus 4.5 (deprecated on Anthropic-operated platforms) and `max_tokens` set to `1`, a multiple-choice response looks like this:

```json
"content": [
  {
    "type": "text",
    "text": "C"
  }
]
```

Either assert on `C` alone or rebuild the whole string in your own code:

```python
prefill = "The answer is ("
text = "C"  # the response's text value
full = prefill + text  # "The answer is (C"
```

Prefills work only on Claude 4.5 and earlier models that aren't retired on your platform; other models return a 400 error.